**Worked example: a minor bug in an experimental parser**

Suppose a server ships an experimental parser that a default install exposes but never uses, and the attack-surface-analysis skill of Anthropic's Claude Security plugin for Claude Code is run on it. The case is hypothetical, and the rules applied are those of stage 1, Default Attack Surface Reduction.

*Why the parser qualifies.* It is reachable in the default configuration and unused by default functionality. Those are also the two conditions under which stage 2, which maps reachability, marks an unintended-early finding as a candidate for gating in stage 1.

*A likely vulnerability turns up while tracing.* Claude's instructions are to flag it at once and handle the details as sensitive. Reporting of every kind, including coordinated disclosure, belongs to the user.

*The bug looks low in severity.* That does not weaken the case for a gate, a change that removes the code from an attacker's reach. The skill holds that severity of individual bugs in candidate code is not the point, because even a low-severity bug in experimental code underscores that the code should not be reachable without explicit enablement.

*Designing the gate.* If the parser runs before its enablement check, the gate fixes that ordering itself. Otherwise it uses the platform's smallest native always-on mechanism, such as an existing option or a build flag, and brings no framework of its own. The patch is drafted and then adversarially reviewed.

*Testing.* A regression suite covering all basic default functionality is delivered as `regression.patch`, with instructions for running it. The gate is reported as unverified.